`auto-play-audio-failed` is the event that the Zoom Video SDK for Web fires when the browser has blocked autoplay. The Zoom plugin's event-handling guide, kept in Anthropic's knowledge-work-plugins repository, lists handling it among its five key points, on the grounds that the browser may block audio autoplay. The guide's sample handler takes no payload and logs a reminder to show an enable-audio button.

```javascript
client.on('auto-play-audio-failed', () => {
  console.log('Auto-play blocked - show enable audio button');
});
```